A ceramicist's video of a new glaze draws attention overnight, and by morning twenty-five comments and mentions are waiting. Some ask about prices, some are just hearts, and one is a complaint about a chipped mug. She needs to know where to start.

In the Bolta for Social Media plugin from the Claude marketplace, the `community-triage` component handles this sorting. It places the comments and mentions waiting for the user into three groups: reply, leave, or hand to a person. It ranks them by urgency and by buying interest, the two things she is trying to weigh. The plugin's listing says to use `community-triage` when 10 or more reply drafts, comments or mentions are waiting, a threshold that her twenty-five exceed.